**Q: What does the Claude API send back if I try to register a storage bucket that sits in a region Anthropic doesn't cover?**

Expect HTTP 400 with `unsupported_region` in `error.details.error_code`. The beta Create External Storage endpoint (`POST /v1/organizations/external_storage`) uses that code when `provider_config.region` isn't a region where External Storage is available. Check the region value in your request body. For a Google Cloud Storage bucket it must be one of the single regions listed in the setup guide, such as `us-east5`; dual-regions and multi-regions aren't supported. For an Amazon S3 bucket there is also a check at a later step: activating the storage fails if Anthropic can't use buckets in that AWS region.